The partner-built Zoom plugin for Claude covers the case where a Zoom Meeting SDK Web app runs in an environment that cannot be cross-origin isolated. Its SharedArrayBuffer and Gallery View reference gives an enterprise proxy and incompatible embeds as examples of such environments. Under that condition, the reference says to treat gallery view and HD features as best-effort and to fall back gracefully.